**When the full `agent.message` lands on a Managed Agents stream, should I merge it with the partial text already on screen?**

Replace, don't merge. With live previews in Claude Managed Agents, find the preview whose `id` matches the buffered `agent.message`, discard the accumulated text, and render the message's own content in that spot.

A second exit is needed too. When a turn errors or is interrupted, the buffered event may never arrive, but `span.model_request_end` still does, so close leftover previews there. In Python, where `previews` maps event IDs to accumulated text and `show` and `close` are your UI functions:

```python
if event["type"] == "agent.message":
    previews.pop(event["id"], None)
    show(event["id"], event["content"])
elif event["type"] == "span.model_request_end":
    for event_id in previews:
        close(event_id)
    previews.clear()
```